**The follow-up batch needs the beta opt-in too**

Opting in on the first batch doesn't carry over to the second. A developer who created a Claude Message Batch with Resumable Messages, found a paused request, and is now building a new batch to continue it has to opt in to the beta again when creating that batch. In the SDK, that means calling the beta batch methods. Over HTTP, it means sending the beta header `resumption-2026-10-08` with each batch creation.